**What will be saved, Validation and Server name (MCP Inspector)**

**What will be saved**, **Validation** and **Server name** are collapsible parts of the step that configures a Server Card's remote in the MCP Inspector web client (2.21.0 and later). **What will be saved** previews the URL and headers exactly as they will be saved and sent, with secret values masked. **Validation** reports the schema check, the URL that answered, and warnings such as a card fetched over plain HTTP. **Server name** defaults to an id derived from the card's name, or to the next free one, such as `weather-2`, when that id is taken.